# Briefing: Regulators That reg-feed-watcher Cannot Follow by Feed

**Subject.** The reg-feed-watcher skill in Anthropic's claude-for-legal regulatory-legal plugin watches regulatory feeds, but its Regulatory Source Catalog (URLs verified as of May 2026) records several important bodies that publish no feed or have retired their RSS.

**Monitoring options.** The catalog gives three ways to follow such bodies:
- Web-page change detection, which is not currently built in.
- Email newsletter forwarding, which requires a Gmail/Outlook MCP integration.
- Manual checking through the reg-feed-watcher "manual entry" path.

**Feeds that were withdrawn.** The RSS feed for OFAC Recent Actions (`https://ofac.treasury.gov/recent-actions`) was retired in January 2025, and email is the supported channel. ENISA, which covers cybersecurity and NIS2 guidance, discontinued its RSS, and a new subscription mechanism is pending.

**Bodies with no RSS located.** Ireland's DPC has no RSS, and the catalog calls it critical for GDPR enforcement. The California Privacy Protection Agency (CPPA) offers an email list only. NYDFS and Germany's federal data protection authority, the BfDI, are HTML only. The attorneys general of New York, Illinois, Colorado, Connecticut, Virginia and Massachusetts post press releases on HTML pages.

**Partial coverage elsewhere.** Two federal entries can be reached in part through another channel. The news page of the Commerce Department's BIS (`https://www.bis.gov/news-updates`) is HTML only, so the catalog directs users to the Federal Register API for rule-level events. HHS OCR is included in the HHS-wide RSS, but no OCR-specific feed exists.